`tool_actions` is the object in a Claude Code Analytics API record that counts tool proposals the user accepted or rejected. Its keys are `edit_tool`, `multi_edit_tool`, `write_tool` and `notebook_edit_tool`, matching Claude Code's Edit, MultiEdit, Write and NotebookEdit tools. Each key holds an `accepted` count and a `rejected` count.

```json
"tool_actions": {
  "edit_tool": { "accepted": 45, "rejected": 5 },
  "multi_edit_tool": { "accepted": 12, "rejected": 2 },
  "write_tool": { "accepted": 8, "rejected": 1 },
  "notebook_edit_tool": { "accepted": 3, "rejected": 0 }
}
```